A bike shop manager asks for this week's leads and sees a notice about authentication on his CRM connection. He assumes the system is down and starts looking for an old spreadsheet export to upload instead.

The Small Business plugin from Anthropic tells its skills not to jump to that conclusion. Its file `crm-of-record.md` states: "An auth banner is not an outage." A banner about authentication does not, taken alone, show that the CRM can't be read.

The prescribed step is to probe with one cheap read first. Only after that test should a skill declare the CRM unavailable and fall back to CSV. The plugin's skills can work from a CSV export, so the fallback exists for the manager if the read fails, but the order matters: test the connection with a single inexpensive read, then decide.